`CreateZoomVideoSDKObj()` starts the initialization pattern that the Zoom plugin's `video-sdk/linux` skill shows for the Zoom Video SDK for Linux. It returns an `IZoomVideoSDK*`. The code then fills a `ZoomVideoSDKInitParams` and passes it to `initialize`, which returns a `ZoomVideoSDKErrors` value.

```cpp
USING_ZOOM_VIDEO_SDK_NAMESPACE

IZoomVideoSDK* video_sdk_obj = CreateZoomVideoSDKObj();

ZoomVideoSDKInitParams init_params;
init_params.domain = "https://zoom.us";
init_params.enableLog = true;
init_params.logFilePrefix = "my_bot";
init_params.videoRawDataMemoryMode = ZoomVideoSDKRawDataMemoryModeHeap;
init_params.shareRawDataMemoryMode = ZoomVideoSDKRawDataMemoryModeHeap;
init_params.audioRawDataMemoryMode = ZoomVideoSDKRawDataMemoryModeHeap;
init_params.enableIndirectRawdata = false;

ZoomVideoSDKErrors err = video_sdk_obj->initialize(init_params);
```